CSV export is the default path, not the fallback, in the ad-manager skill of Anthropic's Small Business plugin. For Google Ads, Claude asks the owner to go to Campaigns, set the date range to last 30 days, click the download icon and choose CSV. For TikTok the steps are Ads Manager, Campaign tab, Export, last 30 days. If the question concerns trend rather than this month, Claude requests 90 days too and explains: "30 days tells us where we are, 90 tells us which way it's moving."